**Minimum changes to make a Claude Messages call threaded?**
*Already calling the Messages API. Just tell me what to add.*

Add two things. Keep calling `/v1/messages`, send the required beta header `message-threads-2026-08-12`, and put a `thread` parameter in the body. Message threads, which are in beta, keep the conversation on the server for a short time. The first request carries the full conversation, `system`, and `tools`, plus:

```json
"thread": {"type": "create"}
```

Later requests carry only the new messages, omit `system` and `tools`, and reference the previous response `id`:

```json
"thread": {"type": "continue", "previous_message_id": "<previous id>"}
```

The response is the usual message. If a continue request returns a 404 with the code `thread_not_found`, resend the full conversation in a new create request.